Yusuf maintains an open-source project and plans to publish a Claude skill with it. He wants to state its license, limit which tools it can use, and record who wrote it and where to get help.

Anthropic's Complete Guide to Building Skills for Claude lists three optional fields for the YAML frontmatter, the block of settings in SKILL.md, beyond the required name and description. The license field is for open-source skills, allowed-tools restricts tool access, and metadata holds custom fields:

```yaml
name: skill-name
description: [required description]
license: MIT
allowed-tools: "Bash(python:*) Bash(npm:*) WebFetch"
metadata:
  author: Company Name
  version: 1.0.0
  mcp-server: server-name
  category: productivity
  tags: [project-management, automation]
  documentation: https://example.com/docs
  support: support@example.com
```

For Yusuf, license covers the first goal and allowed-tools the second. The author, documentation and support entries under metadata cover the third.